**Q: Could I just multiply a typical response time by my case count to tell the team how long each eval round on our Claude app takes?**

A: No. When planning an eval hill-climb on a Claude-powered app, measure the wall-clock duration of a pass instead of estimating it. Time a real run end-to-end, then scale that result to the pass you plan to run. An eval run can take anywhere from minutes to hours, so the number matters when people decide how many rounds to allow between check-ins. This timing is one part of the loop's estimate, next to summed token usage, the provider's per-token prices and a rough allowance for per-round analysis.